Zapier action names are not intuitive, and a guessed one will fail, warns `use-zapier.md` in the build-connector skill of Anthropic's Small Business plugin. The fix it gives Claude is to look up what is enabled and obtain the precise schema ahead of each `execute_zapier_read_action` or `execute_zapier_write_action` call. The Zapier MCP tool that performs this lookup is `inspect_zapier_actions`.